**Removing an org-wide installation doesn't delete data**

Last week Anders, a Slack Grid admin at a shipping group, pulled Claude out of every workspace at once. Claude fell silent, so he marked the cleanup ticket as done. It was only half done.

On Slack Enterprise Grid, when a Grid admin removes an org-wide installation of the Claude app, from the whole grid or from one of its workspaces, Claude stops responding but Claude Tag deletes nothing. The Claude-side data that Anthropic stores, including session transcripts, memory, and routines, is still there.

Deletion happens in the Claude admin settings and is an Owner's job. The Owner disconnects the grid, or disconnects a workspace that has its own pairing. Workspaces that were paired individually stay connected and keep their data after a grid disconnect, so each of those needs its own disconnect.